`/review-contract`, a skill in Anthropic's legal plugin, sets out what Claude should review in term and termination clauses. It starts with the initial term, renewal terms, auto-renewal provisions and notice periods. For termination for convenience, Claude asks whether it is available, what notice it needs and whether early termination fees apply. For termination for cause, it asks about the cure period and what constitutes cause. The list ends with the effects of termination (data return, transition assistance, survival clauses) and the wind-down period and obligations.